Six pastel shades in equal amounts on a plain gray page: that is how a tide and swell app for surfers looks after its first pass through Claude Opus 4.5. The developer wants it to feel like open water.

Anthropic's sample `<frontend_aesthetics>` snippet gives Claude specific styling direction from the system prompt. It asks for beautiful, distinctive fonts in place of generic ones like Arial and Inter. On color and backgrounds it says:

```text
- Color & Theme: Commit to a cohesive aesthetic. Use CSS variables for consistency.
Dominant colors with sharp accents outperform timid, evenly-distributed palettes. Draw
from IDE themes and cultural aesthetics for inspiration.
```

```text
- Backgrounds: Create atmosphere and depth rather than defaulting to solid colors. Layer
CSS gradients, use geometric patterns, or add contextual effects that match the overall
aesthetic.
```

The first passage targets the evenly spread pastels, and the second targets the flat gray. The developer adds the snippet to the system prompt and regenerates the screens.